A game studio has Claude order player bug reports by severity, and its eval checks whether each pair of reports comes out in the right order. When the developer divides the reports into two groups, every pair that straddles the divide disappears from the score.

For this situation the eval hill-climbing workflow (`/claude-api hillclimb`) drops its usual train/test split. Splitting is the wrong choice for a cross-case metric, meaning pairwise ordering, ranking or anything else that fragments inside a slice, and also for a small set. She scores the whole set every round and uses reps, repeated runs of each prompt, to tighten the noise. The analyzer that proposes changes reads a few targeted failure transcripts instead of a fixed slice. With nothing held out, per-round scores are labelled directional.